`stop_reason` needs checking on every response in a Claude API turn that uses server tools, including the responses to continuation requests. A turn resumed after `pause_turn`, the stop reason for a paused server-side tool loop, can pause again. Code should keep continuing until some other stop reason appears, and it should limit the number of continuations the way any retry loop is limited.